**Can a Managed Agents session get a second opinion from another model? What does it cost?**

It can. As Anthropic announced on August 7, 2026, a Claude Managed Agents session can have an advisor, which is a model that the session's primary thread consults mid-turn. The advisor is at least as capable as the agent's own model. Anthropic gives planning and a final review as examples of moments when the primary thread might consult it. On cost, each consultation bills at the advisor's rates, so the price of that advice follows the advisor model you choose rather than the model the agent itself runs on.